Accepting an unambiguous match is one form of tolerant tool-call handling for Claude Sonnet 5.5. The model occasionally calls a declared tool by a name that differs only in letter case, writing `bash` where the declared name is `Bash`. The harness, meaning the application code that executes the model's tool calls, can run the call anyway rather than treat it as a fatal error. The condition is that the match leaves no doubt about which tool was meant.